An online marketplace has two analysts who must read the conversation records and safety review files that arrive in its S3 bucket. The platform engineer's quick idea is to grant them read access to the whole bucket, or to edit the deployed template.

He should do neither. For customer-owned storage in Enterprise Frontier Safeguards (EFS, in beta), access to Transcripts and Safety Cases comes from your own users' IAM policies, and the resources created by the Claude Console's setup file stay untouched. He adds three permissions:

* `s3:GetObject` under `transcripts/`, `review-cases/`, `review-responses/`, `review-summaries/`, and `review-notices/`.
* `s3:ListBucket` on the bucket, with an `s3:prefix` condition restricting it to those five prefixes.
* `kms:Decrypt` on the bucket's encryption key.

The analysts' S3 access must end there. No other prefix in the bucket should be granted, which rules out the whole-bucket shortcut.